The region hosting a workspace decides which connection to choose when adding the Ontora connector to Claude: EU for a workspace hosted in the EU region, US for one hosted in the US region. Setup also calls for an Ontora account sign-in and a selection of the workspaces to link. On the question of access, Ontora's listing says: "Access follows your workspace membership and permissions."